**Tuning reasoning per question breaks caching**

A service that raises reasoning depth for hard questions and lowers it for easy ones, inside one cached Claude API conversation, loses the messages cache at every switch. It may lose more. Some models place the thinking configuration before the tools and system prompt, and on those the tools and system caches go too. Giving each route one fixed configuration avoids the repeated misses. The top-level request settings to hold constant are `thinking` and `effort`.